**Scripted runs that leave folders behind**

Sofia, a build engineer, has a shell script that calls Claude Code non-interactively, giving each job an isolated checkout. After a week, the build machine holds dozens of stale directories, and git refuses to delete one of them.

Her script uses `claude -p --worktree`. The `-p` flag runs a prompt once and exits, and `--worktree` puts the run in a worktree, a fresh checkout of the repository. Such a run exits without asking about cleanup, so its worktree is one that Sofia must remove herself:

```bash
git worktree remove <path>
```

If git refuses because the worktree is locked, she unlocks it first and then removes it:

```bash
git worktree unlock <path>
git worktree remove <path>
```

She adds the removal step to the end of her script, after each job's result is saved.